Marta builds a Windows desktop app for a language school, and she wants one object to own every participant's video tile so that nothing is left on screen when it goes away.

The video-rendering example for the Zoom Video SDK on Windows has a C++ class for this, `VideoCanvasManager`. The example belongs to the Zoom plugin, found in the partner-built folder of the GitHub repository anthropics/knowledge-work-plugins. The constructor takes two things: the parent window handle (`HWND`) and a pointer to the SDK (`IZoomVideoSDK*`). Each video, local or remote, gets its own child window inside that parent. The destructor calls `UnsubscribeAll()`, so deleting the manager triggers the cleanup.

```cpp
VideoCanvasManager::VideoCanvasManager(HWND parentWindow, IZoomVideoSDK* sdk)
    : m_parentWindow(parentWindow)
    , m_sdk(sdk)
    , m_selfVideoWindow(nullptr)
    , m_selfCanvas(nullptr) {
}

VideoCanvasManager::~VideoCanvasManager() {
    UnsubscribeAll();
}
```